**I'm porting a script that lists deployment runs over to Google Cloud, the Anthropic managed option. What's the endpoint, and where do my project and workspace go?**

Both go in the URL path. On Google Cloud (Anthropic managed), the beta List Deployment Runs endpoint for Managed Agents is a GET request to:

```
https://claude.googleapis.com/v1/projects/$ANTHROPIC_GOOGLE_CLOUD_PROJECT/locations/global/workspaces/$ANTHROPIC_GOOGLE_CLOUD_WORKSPACE_ID/invoke/v1/deployment_runs
```

The host is `claude.googleapis.com`. Your project follows `projects/`, the location segment is `global`, and your workspace ID follows `workspaces/`. After `/invoke` comes the familiar Claude API path, `/v1/deployment_runs`. Anthropic's example for this platform sends no `anthropic-workspace-id` header, unlike the one for Claude Platform on AWS. It keeps `anthropic-version: 2026-10-21` and `anthropic-beta: managed-agents-2026-04-01`, and authenticates with a Google access token.